**How does the Litigation Legal plugin learn that I'm in-house and mostly on the defense side?**

Run the `/cold-start-interview` skill, which is the house cold-start for the Litigation Legal plugin. The interview branches by role, with paths for in-house, firm associate and solo, and by side, with paths for plaintiff, defense and both. In your case it would follow the in-house and defense branches. Along the way it captures your risk calibration, landscape and house style, and then it writes the practice profile. The skill sits alongside others in the same plugin, such as `/brief-section-drafter` and `/chronology`.